A `predefined_agents` list, used under enabled `subagents` or `workflows` in a Claude Managed Agents (beta) `multiagent_20261001` config, does not need uniform entries. A string ID, an agent object and a self reference can appear side by side:

```json
"predefined_agents": [
  "agent_abc123",
  { "type": "agent", "id": "agent_def456", "version": 4 },
  { "type": "self" }
]
```

In the object form, `id` names the agent and `version` is optional. The `{"type": "self"}` form carries no ID. The whole list holds at most 20 entries.